A podcast-transcript summarizer estimates input size by dividing character count by a fixed number, and the estimate keeps missing. The app calls Claude on Amazon Bedrock's `bedrock-runtime` endpoint, and its developer wants a real measurement of how large each transcript is.

Token counting is the feature that fits, with two conditions on this endpoint. First, it is available on select models only, so the developer should confirm that the model in use is among them. Second, the route is Amazon Bedrock's own `CountTokens` API, called with an AWS SDK such as `boto3` for Python. An app that sends its messages through an Anthropic client SDK therefore needs an AWS SDK alongside it for the counting step. AWS describes the API at `https://docs.aws.amazon.com/bedrock/latest/userguide/count-tokens.html`.